Setting `"compaction": {"type": "summarize"}` on a Claude Messages API request is only half of asking for a conversation summary. Because on-demand compaction is still in beta, the request also needs its beta header, whose value is `compact-2026-09-04`. Keep sending it after the summary arrives, since each subsequent request that carries the returned signed `compaction` block requires the same header.